Typing the bare agent ID into both link fields is a mistake when a Keycloak user is tied to a self-hosted Claude Managed Agents agent. The agent ID alone belongs only in **Username**, while **User ID** needs the full `sub` value that the agent's workload authorization grants carry. Both fields are filled in while linking the deployment's identity provider to the user, a step that the Keycloak administrator does on that user's **Identity provider links** tab.